**Worked example: adding an organization to a Claude for Government tenant**

Dana is a tenant administrator, one of the people who manage her agency's Claude for Government deployment across all of its organizations. A new team needs an organization of its own, and she works through the tenant admin portal to provide one.

She begins on the **Organizations** page, which shows every organization in the tenant and is where new ones are created. She creates one for the team.

Seats come from the pool of a billing account. On the **Seats** page, Dana distributes seats from the pool of the account that funds the new organization. She then turns to **Billing**, a tab that is available to her tenant, to see the account's balance and set a spend cap limiting how much this organization can draw from it.

The team asks whether it can choose its own value for a product setting. Dana looks at **Config**, where settings that apply to every organization are set. A setting there can optionally be locked, and organizations can't override a locked one. This setting is locked, so the new organization cannot change it.

To see the organization's admin view, she can open it from the **Organizations** page or use **Switch to org view**, a link at the bottom of every tenant admin page.

A few weeks later she opens **Analytics** and views usage and estimated spend by organization. The page can also break the figures down by member, product, or model. She downloads the numbers as a CSV file.